Three layers ought to appear whenever a pharmacy-inventory service asks Claude to reconcile stock counts, but the developer sees fragments spread across two monitoring tools. With the Anthropic SDK and SDK tracing set up, calling the SDK from inside one of your own OpenTelemetry spans gives this nesting: your span on the outside, the SDK span inside it, and the Claude API span inside that. Two conditions apply. First, all of these spans have to reach the same observability platform, which can then display them as a single trace. Second, the SDK writes the `traceparent` header, the W3C header where the API reads trace context, by using your application's propagator. If the service uses a non-W3C propagator such as B3, add the W3C trace context propagator as well.